An online retailer wants to measure the size of 40,000 product description prompts before a rewrite job. The developer needs to know what the measuring will cost and how quickly it can run.

Token counting on the Claude API, at `/v1/messages/count_tokens`, is free to use. Its constraint is a requests per minute (RPM) limit set by usage tier:

| Usage tier | RPM |
| --- | --- |
| Start | 5,000 |
| Build | 10,000 |
| Scale | 20,000 |

With one request per prompt at the maximum rate, 40,000 counts take at least eight minutes on Start, four on Build, and two on Scale. The developer should pace the calls to stay under the tier's number. If the job needs more throughput than the tier allows, higher limits can be requested.